A finance director receives a request to fund a cleanup of aging software. The engineers say the old code keeps them from building anything new, and she wants to know whether other companies report the same thing or whether hers is unusual.

Anthropic's guide "The Code Modernization Playbook" cites survey evidence on this question. According to a survey conducted by Protiviti, which the guide describes as recent, nearly 70% of organizations cite technical debt as a primary inhibitor on their ability to innovate. The figure appears under the trend the playbook calls rising technical debt and security risks. In her notes, the director should attribute the number to Protiviti and keep the word "nearly," since the share is given as just under 70%. It reflects what surveyed organizations said about themselves.